Water rights filings in one western county run to hundreds of pages each, and a developer at an agricultural lending app has put them behind a search box. Her design is the common one for searching a document collection with a large language model: retrieval-augmented generation (RAG), where material is retrieved from the collection and handed to Claude along with the question. Loan officers say the search is unreliable when they need one exact filing.

Both of her conditions are ones under which basic RAG might be insufficient: the documents are large, and precise retrieval is crucial. An advanced RAG approach called summary indexed documents suits this case. Claude first writes a concise summary of each filing, then ranks how relevant each summary is to the loan officer's query. A code-based example appears in the Claude Cookbook's summarization recipe at https://platform.claude.com/cookbook/capabilities-summarization-guide.